`Nothing started. /ship is a command built into Claude Code`, or the same message for `/steward`, means that you have another command with the same name, such as one from a plugin. To run that other command, type its full name as shown in the message or the `/` menu:

```text
/my-plugin:ship
```

To run the built-in command, which opens a pull request (`/ship`) or watches an open one (`/steward`), type `/ship` or `/steward` again.